Two approaches exist for bringing Claude Managed Agents (beta) agents and environments into being. One is SDK code, such as creation calls in Rust; it is the fallback, and it comes with two rules: run it in setup, and save the returned IDs, because agents are persistent and are referenced by ID afterward. The preferred approach treats the definitions as version-controlled files. The CLI command that syncs those files is `ant apply`.